Claude answers a hotel revenue manager's request with two actions at once: check room availability and change a nightly rate. The chain's developer wants her screening service to approve the lookup and refuse the rate change, so she sketches a reply with one decision per action.

Inference hooks, available only to Claude Enterprise organizations, don't work per call. When Claude produces tool calls, Anthropic sends her AI security server (the HTTPS service that returns allow or deny verdicts) one tool call frame listing them. A single verdict covers that whole frame, so she can't let the lookup through while denying the rate change. Her policy has to decide on the set.

She needs no second route. The tool call frame goes to the same endpoint as the prompt frame, which carries the conversation transcript, and it has the same headers, signature, and top-level fields.